A product manager whose team tracks its Playwright results in TestDino wants to look through the team's planned milestones and add a new one without leaving her editor. The testdino-releases skill, part of the TestDino plugin in the GitHub repository anthropics/claude-plugins-community, is written for this kind of work. Its description says to use it when a user wants to browse, inspect, create, or update releases in a TestDino project, and it uses "milestones" as another word for releases.

The skill covers four tools: `list_releases`, `get_release`, `create_release`, and `update_release`. Browsing the milestones maps to `list_releases`, a close look at one maps to `get_release`, and her new milestone is made with `create_release`. Later edits go through `update_release`.